**Q: Does forking a Claude message thread create a server-side branch that shares state with the original?**

No. In the SDK helper for message threads (a Claude API beta, header `message-threads-2026-08-12`), `thread.fork()` makes a copy of the conversation, the fields, and the request options without sending any request. When the fork takes its first turn, it uploads the entire conversation in a new create request, the kind that starts a thread. From then on the original and the copy are independent.

```python
branch = thread.fork()  # nothing is sent yet
```

The method is `thread.Fork()` in C# and Go, `$thread->fork()` in PHP, and `thread.fork` in Ruby.